**Escaping hidden characters in browser approval prompts**

An approval prompt is only reliable if the text a person sees matches what executes, and input to a browser tool may contain content the model relayed from a web page. With the Anthropic Python SDK's `browser_toolset_20260801` (on `client.beta.messages`), pass both the tab URL and the tool input through `json.dumps`, which escapes all control and non-ASCII characters. Do so inside `confirm`, whose `BetaConfirmContext` supplies `member`, `tab_url` and `input`. The example prompts only for script execution and uploads.

```py
def confirm(context: BetaConfirmContext) -> bool:
    if context.member not in {"javascript_exec", "file_upload"}:
        return True
    where = json.dumps(context.tab_url) if context.tab_url else "an unknown page"
    what = json.dumps(context.input.to_dict(), indent=2)
    return ask_user(f"Allow {context.member} on {where}?\n{what}")  # your own prompt
```